Scalekit accepts ID-JAGs for MCP Enterprise-Managed Authorization, with support in early access on its Enterprise plan. ID-JAGs (Identity Assertion JWT Authorization Grants) are issued by an enterprise identity provider and exchanged by the MCP client for an access token at the MCP server's authorization server. Scalekit provides this as Cross App Access (XAA), which Scalekit enables per workspace on request.